# Recipe: put the wait tool back after a `tool_removal`

**Use this when** a Claude Messages API request with async tools fails with a 400 `invalid_request_error` containing `must leave the wait tool available after its last message`, and the cause is a `tool_removal` block that withdrew the wait tool. The API returns this error before calling Claude.

**Why it happens.** While `messages` contain a running result (`status: "running"`) or a late result (a result following an earlier one for the same call), the wait tool must be available once the last message is reached. That stays true when no call is running anymore. The tool also needs an entry in `tools`; a missing entry gives a different error, `a request with a running or late result needs an entry for the wait tool`.

**What to send.**

```json
{
  "role": "system",
  "content": [
    {
      "type": "tool_addition",
      "tool": { "type": "tool_reference", "name": "wait" }
    }
  ]
}
```

**Steps.**

1. Leave the wait tool's entry in `tools`. The block above only points at that entry by name, and a `tool_addition` block can't define the wait tool.
2. Place the `system` message at the end of `messages`, after the last `user` message.
3. Without a message thread, keep the message in `messages` on all later requests.
4. On a message thread, include the block in the continue request that sends the result.

**Watch for.** A thread request that sends a result can also return a 404 `thread_not_found`, so handle that status next to the 400.